To replace an aging alert receiver without touching it, an engineer at a sailing-weather app registers a second one at the identical address, intending to remove the first afterward. Anthropic answers with a `409`.

Organization webhooks, in beta on the Claude API, refuse any request that would make two enabled endpoints share a URL. Editing the existing endpoint avoids the conflict: `POST /v1/organizations/webhooks/{webhook_endpoint_id}` can change its `url`, `name`, `description`, `enabled_events`, or `state`. If a new endpoint is really needed, it can use a different URL, or the old one can be deleted or disabled first with this update body:

```json
{
  "state": "disabled"
}
```

Anthropic skips events for a disabled endpoint and doesn't send them later, so the engineer should catch up on missed events after the swap.